In a spreadsheet-modeling assistant, one Claude model does the work and consults a second model when a formula gets tricky. The developer upgrades the working model to Claude Fable 5.2, leaves the consultant on Claude Fable 5.1, and gets a 400 error.

This setup is the advisor tool, which is in beta. The working model is the executor, and the consulted one is the advisor. A Claude Fable 5.2 or Claude Mythos 5.2 executor accepts only Claude Fable 5.2 or Claude Mythos 5.2 as its advisor. Claude Fable 5.1 and Claude Mythos 5.1 advisors are both rejected with a 400.

The fix is to set `model` in the advisor tool definition to `claude-fable-5-2` or `claude-mythos-5-2`. Because this edits `tools`, it belongs in new conversations: sending earlier thinking blocks back after such an edit returns a 400 error by default. A Claude Fable 5.2 advisor also returns its advice encrypted.